Claude Cowork carries out several steps in Zapier's homepage concepting workflow, as described by Head of Product Marketing Joe Stych. Claude navigated to the live page in Chrome, identified the core page modules, and generated a revised homepage aligned to new positioning, delivered directly as an HTML mockup. In the case Stych described, he had a shareable draft in about 15 minutes and passed it to Zapier's CMO and CEO for iteration. It had enough fidelity to evaluate copy direction and page structure before deeper production work.